**Hooks and subagents in the Claude Agent SDK**

Hooks run custom code at key points in the agent lifecycle. Subagents are specialized agents that get spawned to handle focused subtasks. Both capabilities come from Claude Code, and both are available to developers in the Claude Agent SDK, the library that makes Claude Code's agent programmable in Python and TypeScript.